Webhooks are supported in Claude Managed Agents, according to Anthropic's May 6, 2026 announcement of the public betas for multiagent orchestration and outcomes. They pair with outcomes, the feature in which a separate grader checks an agent's output against a developer's rubric for success. A developer can define an outcome, let the agent run, and get notified when it is done.